`ANTHROPIC_FOUNDRY_API_KEY` is where the Anthropic PHP SDK's Microsoft Foundry client reads its key. The client, `Foundry\Client`, has a private constructor and is created through the static method `fromEnvironment`, which requires either `baseUrl` or `resource`. With a base URL, the setup looks like this, where `<resource>` is a placeholder to fill in:

```php
use Anthropic\Foundry;

$client = Foundry\Client::fromEnvironment(
    baseUrl: 'https://<resource>.services.ai.azure.com/anthropic/v1',
);
```